To stop a weekend job from stalling, a courier firm's developer wrote a handler that approves whatever the agent asks permission for. The agent mixes built-in tools with tools from the firm's MCP (Model Context Protocol) server.

That handler needs to change. A Claude Managed Agents definition in Python can list `agent_toolset_20260401` and an `mcp_toolset` together:

```python
agent = client.beta.agents.create(
    name="MCP Agent",
    model="claude-opus-5-6",
    mcp_servers=[
        {"type": "url", "name": "my-tools", "url": "https://my-mcp-server.example.com/sse"},
    ],
    tools=[
        {
            "type": "agent_toolset_20260401",
            "default_config": {"enabled": True, "permission_policy": {"type": "auto"}},
            "configs": [
                {"name": "web_fetch", "enabled": False},
                {"name": "web_search", "enabled": False},
            ],
        },
        {"type": "mcp_toolset", "mcp_server_name": "my-tools"},
    ],
)
```

Both web tools are off here and should be enabled only for a job that needs the web. Under the `auto` permission policy, a call can pause and wait for approval. When nobody is watching, the answer is `deny`; answering `allow` to every paused call is never right.